Registered music services, Sonos favorites and Sonos playlists each have a lookup tool available in Claude: `get_registered_music_services`, `get_sonos_favorites` and `get_sonos_playlists`. Shuffle, repeat and crossfade share one tool, `get_shuffle_repeat_crossfade`. Night sound and speech enhancement share another, `get_night_sound_and_speech_enhancement`. All five names start with `get_` and appear in the Claude marketplace tool list for the Sonos plugin, which controls a Sonos system directly from Claude.